A Rust programmer must support both the settled and the preview version of a feature, and the two are nearly identical. She is tempted to generate both copies from one template to avoid repeating herself.

In anthropics/anthropic-sdk-rust, Anthropic's Rust SDK for the Claude API, CLAUDE.md asks for something else. Stable and beta share one generic type, whose type parameter never has to be written. What cannot be generic is written out twice, and a long beta copy goes in a `beta.rs` beside the stable code.

New code does not use a macro for this, and it has no `macro_rules!` where plain code will do. The stated reason is that users read the code. Her order of work is therefore to try one generic type first and write out a second copy only for what cannot be generic.